**Turn one of my chat and turn three both show `"diagnostics": null`. Same meaning?**

Not necessarily. In cache diagnostics on the Claude API, the `diagnostics` field of the response `Message` is `null` in three separate situations, and your own request tells you which applies.

On turn one you pass `previous_message_id` as `null`, so there is nothing to compare and the field is `null`. On turn three, provided you sent the previous response's `id`, `null` means nothing diverged before the last cache breakpoint. The third situation is a request that left out the `diagnostics` object entirely, which also gets `null` back. Check that turn three really included the object with a real `id` before reading the result as a match.